CoCounsel is Thomson Reuters' AI platform, and Thomson Reuters uses Claude to power it. The platform helps legal and tax professionals synthesize expert knowledge and deliver comprehensive advice to their clients. Anthropic featured Thomson Reuters as a customer in its June 23, 2025 announcement of Citations, the API feature that lets Claude reference passages in source documents.